Claude Tag's setting for Slack Connect channels is off by default, and an Owner or a Claude Tag admin can turn it on. Slack Connect channels are the Slack channels shared with another organization. Once one of those two roles allows it, Claude can answer in such channels. Anthropic introduced this control in a beta announced in the Claude changelog on October 14, 2026.